Privacy, an admin permission area in Claude Enterprise custom roles, covers how the organization's data settings are seen and changed. Its View level displays data retention settings, export configuration, sharing settings, geolocation settings, and the US-only inference setting. Its Manage level lets a member edit retention periods, run data exports, change sharing settings, and configure geolocation and US-only inference. Only members whose role is set to "Custom" receive this access from a custom role.